**Something better than a spinner while Claude reasons?**

*Users stare at a loading icon while Claude Opus 5.6 thinks, and they assume the app hung. What can a stream give me before the summary lands?*

Two features help, and both are in beta. They matter because Claude Opus 5.6 and Claude Sonnet 5.6 deliver each thinking summary only after the reasoning ends.

- **Estimated token count:** stream it to show progress while Claude thinks.
- **Thinking titles:** request them in place of summaries to show what Claude is working on. Set `display` to `"titles"` in the Claude API `thinking` parameter.

Titles have limits to design around. Only streaming requests receive them, and not every thinking block gets one, so your interface needs a fallback for blocks without a title.